**Aiming an investigation at diagnosis and leaving a trail**

Two goals shape a request to look into an alert: the work should focus on diagnosis, and the next person to handle the alert should find the record in its Slack thread. In a message to `@Claude`, asking "when it started, what changed around then" serves the first goal, while adding "post findings here" serves the second. Both phrases belong to the Claude Tag prompt for investigating a single alert, sent as a reply in the thread where that alert landed.